`registry/queries.json` is the file that drives the registry search step of Anthropic's Clinical Trial Forecast skill, a step that applies only to runs with an outside registry route. It lists the queries for each group. Every query carries `params` (condition or intervention, status, phase, `study_type`, and `advanced_query` written in the registry's `AREA[...]` syntax) together with a ready-made `api_url`.